**Q: I'd like a hands-on way to work out who does what before we bring an agent onto my team. Is there an exercise for that?**

Yes. Claude Academy's course "Building Effective Human-Agent Teams" includes an exercise called "Draft your roster," where the roster lays out the jobs on a team of people and AI agents. It has three steps:

1. Name a project starting soon and the people on it.
2. Fill in the brackets of the roster prompt, which opens: "Here's my team and a project we're starting: [team members and what each is good at; the project and its deadline]."
3. Mark one job you would not hand to an agent yet.

The prompt goes on to ask the AI to propose a roster that includes one shared AI agent.